# Design note: live data versus snapshots in Claude Code artifacts

An artifact is a web page that Claude Code publishes from a session to claude.ai. Its data can be a snapshot collected while the session built the page, or it can be fetched through MCP connectors each time someone views it. A status board that people reopen over days suits the second design, since it shows current data.

**Availability.** Connector calls from artifacts work on Pro, Max, Ultra, Team, and Enterprise plans and need Claude Code v2.1.209 or later. An earlier version still publishes the page, but with only the data the session gathered during the build.

**Which servers the page can reach.** The connector has to be one from your claude.ai account. Local MCP servers configured in Claude Code, including those defined in `.mcp.json`, can feed Claude data while it builds the page. After publishing, the page can't call them, so any section that must stay current needs a claude.ai connector behind it.

**Requesting the design.** State both the connector and the data in the prompt:

```text
Build a dashboard artifact of our open pull requests that pulls the live list through my GitHub connector when the page loads.
```

**When data arrives.** The page fetches on load. It can also refresh on an interval, or when a viewer uses a refresh control on the page. Responses are cached in the viewer's browser, which shapes what a returning viewer sees: the cached responses render immediately, and fresh results then update the page.